**Q: Closing a tab with the browser toolset in Claude's beta Messages API. What input does that take?**

The tool is `close_tab`, and its input is the object `BetaBrowserCloseTabInput`. That object has a single field, `tab_id`, a string naming the tab to close:

```json
{ "tab_id": "<tab_id>" }
```

Note how this differs from other tools in the same toolset. The inputs for `double_click` and `file_upload` mark `tab_id` as optional and default to the active tab when it is omitted. In `BetaBrowserCloseTabInput`, `tab_id` is not marked optional: the tool closes the tab with the given `tab_id`.